**I already annotate the regular resources on my MCP server. When I link to one from a prompt message, do I need a different annotation scheme?**

You don't. In the Model Context Protocol (MCP) specification version 2026-07-28, resource links in prompt messages support the same Resource annotations as regular resources. A resource link is prompt content of type `resource_link`, which gives the client a URI to fetch instead of the resource's contents. Annotations are optional metadata about audience, priority and modification times, and on a resource link they help clients understand how to use it. The annotations you know from regular MCP resources are the ones available on links.